**Host and credentials for redacting a memory version on Amazon Bedrock**

Three AWS credentials and a region go into the sample call that redacts a memory version (one change recorded in a memory's history) with the beta Claude API on Amazon Bedrock. The region appears in the host, `https://bedrock.$AWS_REGION.amazonaws.com`. The access key ID and secret access key are passed to curl's `--user` option, and the session token travels in the `x-amz-security-token` header.

```bash
--user "$AWS_ACCESS_KEY_ID:$AWS_SECRET_ACCESS_KEY" \
-H "x-amz-security-token: $AWS_SESSION_TOKEN" \
--aws-sigv4 "aws:amz:$AWS_REGION:bedrock"
```

The last option signs the request for the `bedrock` service using the scheme called AWS SigV4.